**Q: What are the default keys for moving around the indicators in Claude Code's footer? I need the action names for my config.**

They are in the `Footer` context, which handles footer indicator navigation for tasks, teams, diff and artifacts.

- `footer:next` (Right) goes to the next footer item, and `footer:previous` (Left) goes to the previous one.
- `footer:up` (Up or Ctrl+P) navigates up, and it deselects when you are at the top.
- `footer:down` (Down or Ctrl+N) navigates down.
- `footer:openSelected` (Enter) opens the selected footer item.
- `footer:clearSelection` (Escape) clears the footer selection.

That gives you two ways to drop a selection: Escape, or Up at the top. Put your own keys for these actions in a block with `"context": "Footer"` in `~/.claude/keybindings.json`.